**Removed a field, reapplied, and the old value is still there**

*I'm used to declarative tools where absent means gone. Why did `ant apply` keep it?*

Absent doesn't always mean gone here. When you delete a field from a resource file, `ant apply` (part of the `ant` CLI) clears it on the Claude API resource only if the API allows that field to be cleared. If the API can't clear it, the field keeps its current value, which matches what you saw.

A second case also leaves values alone: a field that your file never set stays as it is. To see what a run will really change before it happens, use `ant apply --dry-run`, which prints a field-by-field diff of each update and exits without changing anything.